**Q: I came across a folder called `eval-driven-agent-development` in Anthropic's cwc-workshops repo. What is it, and can I send a pull request?**

That folder in the GitHub repository anthropics/cwc-workshops holds the Eval-Driven Agent Development workshop. It is a hands-on exercise: participants build an eval for a Claude Managed Agent that generates slide decks, and then iterate the agent against that eval to see what the eval reveals.

A pull request would not be accepted. The workshop's README opens with the notice "Workshop materials. Not maintained and not accepting contributions." The README also says that a presenter walks participants through the commands in order, and it lists them for reference.